**Glossary of old and new names in the `anthropic` Python SDK, 0.x to 1.x**

Use this glossary to look up a name found in older Claude API code written in Python. Each entry says what to write on SDK version 1.x. Removed names must be changed in the import and in every reference.

**`anthropic.AI_PROMPT`, `anthropic.HUMAN_PROMPT`.** Both constants are gone in 1.x, and neither has a successor to rename it to.

**`anthropic.lib.streaming.MessageStream`, `AsyncMessageStream`.** These are the types of the objects that come from the `client.messages.stream()` helper. An `isinstance` check on a helper stream names one of them.

**`anthropic.ProxiesTypes`, `anthropic._types.ProxiesDict`.** Removed. Write `httpx2.Proxy`. The `httpx2` package is the maintained fork of `httpx` that 1.x uses as its HTTP layer.

**`anthropic.Stream`, `AsyncStream`.** Still valid, but only for a raw stream returned by `create(stream=True)`. They are the wrong types to test against when the object came from `client.messages.stream()`.

**`anthropic.Transport`.** Removed. Write `httpx2.BaseTransport`.

**`anthropic._types.AsyncTransport`.** Removed. The async counterpart is `httpx2.AsyncBaseTransport`.

**`BetaBase64PDFBlockParam`.** This name in `anthropic.types.beta` no longer exists. `BetaRequestDocumentBlockParam`, in the same module, is the identical type, so only the spelling changes:

```python
from anthropic.types.beta import BetaRequestDocumentBlockParam
```

**`READ_MAX_BYTES`.** The agent toolset constant in `anthropic.lib.tools.agent_toolset` now goes by `DEFAULT_MAX_FILE_BYTES`, and the earlier name was removed:

```python
from anthropic.lib.tools.agent_toolset import DEFAULT_MAX_FILE_BYTES
```

Two pairs here are easy to confuse. `Stream` and `MessageStream` both exist in 1.x and describe different objects, so the right one depends on how the stream was created. `Transport` and `BaseTransport` differ in another way: the first was removed from `anthropic`, and the second is imported from `httpx2`.